**One validation function for all ID tokens, or should refreshed ones from Claude sign-in take a separate path?**

They need at least one difference: skip the `nonce` check for an ID token that came from a refresh. In signing in with Claude, a beta feature, a refresh returns an ID token when its scopes include `openid`, and that token has fewer claims than the one from sign-in.

It keeps the same `sub`, the stable identifier for the person's Claude account within your app, so user lookup works unchanged. It leaves out `nonce`, `auth_time`, `email_verified` and `amr`, so code that requires any of these four claims must not run on it. If you narrow a refresh's `scope` and drop `openid`, don't expect an `id_token` in the response.